Whether a company can deploy under a vendor's AI terms, and what must change first, is answered in two sentences under the heading Bottom line, together with issue counts for the severities 🔴, 🟠, 🟡 and 🟢. Above it sit the document reviewed, date, use case(s) and a governance tier of Standard, Elevated or High. Below it come Term-by-term, AI addendum status, AI policy consistency, Recommended redlines and "If they won't move." This layout is "Vendor AI Review: [Vendor Name]", the report of the `/vendor-ai-review` skill (ai-governance-legal plugin, anthropics/claude-for-legal).